Some chat applications rewrite or shorten old messages before sending the next request. If such an application also returns thinking blocks to Claude Haiku 5.5, the edits invalidate those blocks, which is a breaking change relative to Claude Haiku 4.5. The safe pattern adds each new turn after the existing ones and never alters what came before. That pattern is the append-only conversation, and Claude Haiku 5.5 requires it whenever thinking blocks are sent back.